# Design note: retrying deletes of RBAC Group settings in the Claude Code Managed Settings API

**Context.** A cleanup job at a Claude Enterprise organization removes Claude Code managed settings from RBAC Groups. It calls `DELETE /v1/organizations/claude_code/managed_settings/rbac_groups/{rbac_group_id}`, part of the Claude Code Managed Settings API, which is in beta and limited to Claude Enterprise organizations. One call has two effects: the group's managed settings are deleted, and the group is taken out of `rbac_group_order`. The job therefore needs no separate step to remove the group from that order.

**Problem.** A `503` from a write to this API does not tell the job whether the change took place, because the write may have applied.

**Decision.** The job retries after a `503`, since retrying such a write is safe. It remembers that the earlier attempt returned `503` and counts either of two outcomes of the retry as completion:

| Retry result | How the job treats it |
|---|---|
| HTTP 200 with `type` equal to `claude_code_rbac_group_managed_settings_deleted` | Deleted |
| HTTP `404` with error code `rbac_group_managed_settings_not_found` | The settings are gone |

The 200 body is a `BetaDeletedClaudeCodeRBACGroupManagedSettings` object, and the job logs its `rbac_group_id` field.

**Caution.** The job matches on the error code in `error.details.error_code` and never on the `404` status alone. The endpoint also returns `404` for a request without the header `anthropic-beta: ce-claude-code-managed-settings-2026-10-06` and for an organization that is not enabled for the beta.